API keys are absent from Claude Models on Google Cloud (Anthropic managed). The Claude Console has no way to create one for the Anthropic organization behind this platform, and the beta SDK clients ignore three variables familiar from the Claude API: `ANTHROPIC_API_KEY`, `ANTHROPIC_AUTH_TOKEN` and `ANTHROPIC_BASE_URL`. Authentication uses a Google access token from Application Default Credentials instead. The `ant` CLI treats the first two variables differently: there they outrank the Google Cloud settings and should be unset.